**Q: How do I tell the Anthropic Terraform provider which org to manage? Where do I find the ID?**

Set `organization_id` in the `provider "anthropic"` block. It names the organization that the provider manages. To find the value, run `ant auth status` with the `ant` CLI, which shows the organization's ID.

```terraform
provider "anthropic" {
  organization_id = "00000000-0000-0000-0000-000000000000"

  # workspace_id = "wrkspc_00000000000000000000000"
}
```

The second argument, `workspace_id`, is commented out here because it is optional in this setup. Setting it also pins the workspace that the resources live in. Both values above are placeholders, so replace them with your own IDs.